**What to include for Zoom Video SDK command messaging on Linux**

To set up C++ code for custom command messaging with the Zoom Video SDK on Linux, the partner-built Zoom plugin in Anthropic's knowledge-work-plugins repository pulls in `zoom_video_sdk_api.h`, `zoom_video_sdk_interface.h` and `glib.h`, followed by a namespace macro:

```cpp
#include "zoom_video_sdk_api.h"
#include "zoom_video_sdk_interface.h"
#include <glib.h>

USING_ZOOM_VIDEO_SDK_NAMESPACE
```

For developers who want Zoom's own reference code, the plugin's command channel example links to https://github.com/zoom/videosdk-linux-raw-recording-sample and labels it the official sample.